**Q: Our help desk hears "the Zoom call was choppy" all day long and we have nothing to look at. What numbers on call quality would Zoom QSS actually give us?**

Zoom QSS (Quality of Service Subscription) provides seven quality metrics, according to the QSS monitoring use case in the partner-built Zoom plugin for Claude. Four describe how data moves: bitrate is the data transfer rate, latency is the network delay, jitter is the variation in latency, and packet loss counts lost data packets. Two describe the picture: video resolution and frame rate, meaning video FPS. The last is CPU usage, the CPU load on the Zoom client. For a choppy call, that gives your team network, video and client measurements to examine.